**Q: I'm new to people ops and about to try `/draft-offer` from Anthropic's HR plugin for the first time. What should I gather beforehand, and am I stuck if I'm missing something?**

The command asks for six things:

- Role and title: the position being offered
- Level: Junior, Mid, Senior, Staff, etc.
- Location: where the person will be based
- Compensation: base salary, equity, and signing bonus if applicable
- Start date
- Hiring manager: who the new hire will report to

Missing a few of these does not block you. The skill, which belongs to the `human-resources` plugin in Anthropic's `anthropics/knowledge-work-plugins` repository, states: "If you don't have all details, I'll help you think through them." You can start with what you know and work out the rest with Claude.